**Our integration has been sending fast mode requests to Claude Opus 4.7, and they now come back as errors. I assume Anthropic retired Opus 4.7 altogether?**

No, Claude Opus 4.7 still works at standard speed. What stopped working is fast mode on that model: when Anthropic brought fast mode to Claude Opus 5, fast mode requests to Opus 4.7 began returning an error. To stay on Opus 4.7, send your requests at standard speed. If you want to keep using fast mode on the Claude API, it runs on Claude Opus 5 as a research preview, at $10 per million input tokens and $50 per million output tokens.